# Troubleshooting quick entry in Claude Desktop on Mac

Quick entry opens Claude from any application with a keyboard shortcut. When part of it does not respond, check the requirements below.

**Double-tapping Option does nothing.** Confirm that Claude Desktop is installed and running. It may be in the background, but it cannot be closed. Check that the Mac is on macOS 12 or later. Then review the Accessibility permission, which quick entry requires to function. Finally, see which shortcut is set: **Quick access shortcut** can be Double-tap Option (the default), Option + Space, or a custom keyboard shortcut, so a different combination may be active.

**Screenshots or window sharing fail.** Capturing a screenshot and sharing an application window both require the Screen recording permission.

**Voice dictation is unavailable.** Dictation needs macOS 14 or later, even though the rest of quick entry works from macOS 12. It also requires the Speech recognition permission, which applies on macOS 14+ only, and its shortcut is off until you enable it.

**The shortcut collides with another app.** Switch **Quick access shortcut** to Option + Space, or define a custom combination that your other apps do not use.

**Where to make each change.** The three macOS permissions (Screen recording, Accessibility and Speech recognition) are reviewed or changed in System Settings > Privacy & Security. The shortcuts themselves live inside Claude Desktop, at **Settings > Desktop app**. If your app shows the older Settings layout, go to **Settings > System**, under **This computer**.